A mismatch report starts to look like noise when real problems and harmless absences are lumped together. A production record citing a nonexistent work order needs attention, whereas a supplier with no purchase orders in the window generally does not, even though in both cases a well-formed key finds no match. To prevent that confusion, the `data-consolidate` skill in Anthropic's Claude for Manufacturing plugin distinguishes Class 1, the orphan record, from Class 6, the genuine one-sided record.